**Token fields in a usage report result**

`uncached_input_tokens`, `output_tokens` and `cache_read_input_tokens` are token count fields on each result in the messages usage report of Anthropic's Admin API (`usage_report/messages`). The first counts uncached input, the second counts output, and the third counts input read from the cache. Results sit in the `results` list of each time bucket. In Python, with `result` as one such entry, they can be read with a default of zero:

```python
uncached = result.get("uncached_input_tokens", 0)
output = result.get("output_tokens", 0)
cache_reads = result.get("cache_read_input_tokens", 0)
```